**Three delegation patterns at a glance**

Parallelization, specialization and escalation all work well for delegation in Claude Managed Agents (beta).

- **Parallelization** runs independent subtasks at once, such as searching multiple sources or analyzing separate files, and the agent synthesizes the results.
- **Specialization** routes work to domain-focused agents, a security or documentation agent for instance, so that no single agent carries every capability.
- **Escalation** brings in a more capable agent or model for a subset of complex subtasks.

The best fit for multiagent coordination is a complex task that spans a variety of surfaces or breaks into well-scoped tasks serving one overall goal.